Members who log in to Claude can get their admin-configured plugins connected without passing through a sign-in page or authorizing again. Three things have to hold for this to happen: the plan must be eligible, the member's email must match, and the plugin's MCP server must accept Claude as a trusted issuer. Anthropic's Claude changelog announced the behavior as a beta on November 3, 2026, under the title "Plugins auto-connect at Claude login".